Help-desk tickets at a bike-share startup keep arriving with the same vague line: "something changed in our Claude setup yesterday." The developer on rotation wants one chronological list to scroll through instead of asking five people.

The Activity Feed of the Compliance API is that list. `GET https://api.anthropic.com/v1/compliance/activities` returns authentication, chat, file, project, administrative, and platform activity across the organization, with the most recent entry first. Each entry has a `type`, and there are hundreds of distinct ones; `claude_chat_created` and `claude_file_uploaded` are two examples. The Compliance API must be enabled, and the key must have the `read:compliance_activities` scope.

```bash
curl --fail-with-body -sS \
  "https://api.anthropic.com/v1/compliance/activities?limit=1" \
  -H "x-api-key: $ANTHROPIC_COMPLIANCE_ACCESS_KEY" \
  -H "anthropic-version: 2026-10-21"
```

With `limit=1`, this call shows only the latest activity, a quick check before building the full view.